# Worked example: models, speed, limits, and starter projects for an engineering team

An administrator runs a third-party (3P) deployment of Claude Desktop for engineers and has four goals. Features added in v20.10192.0 (2026-12-29) addressed each one.

**Goal 1: take one model family out of use.** The model list, `inferenceModels`, includes `opus` models. The administrator names the `opus` family in `deniedModels`, a setting that turned off single Claude models or a whole family in Claude Desktop even when the model list had them. All other models stayed available. The setting did not reach the Microsoft 365 add-in or Claude Code in a terminal.

**Goal 2: offer quicker output in the Code tab.** Fast mode gave faster output at the same model quality for a higher price. The administrator sets `supportsFastMode` on those models in `inferenceModels` for which the provider has fast mode. It was possible on the Claude API, on a gateway, or, for some models and regions, on Vertex AI.

**Goal 3: leave resuming at the token limit to each engineer.** With auto-continue, a Code session stopped by the limit carried on by itself once the limit reset, provided that the reset came within 24 hours. The administrator sets `autoContinueAtUsageLimit` to `false` in Claude Code's managed settings, which kept the feature off unless a user turned it on.

**Goal 4: give everyone the same starting point.** `managedProjects` supplied ready-made projects with instructions for Claude, and every user received a copy. When the administrator revises the instructions later, only the copies that users haven't changed pick up the revision.